**Q: How do Claude Fable and Claude Mythos relate when it comes to reusing each other's reasoning mid-conversation?**

Version matters more than the name. Within one version, the two models read each other's thinking blocks, which hold the reasoning from earlier turns: Claude Fable 5.1 reads Claude Mythos 5.1's blocks and the reverse, and the same holds for 5.2 and for 5.

Across versions, newer reads older. Fable 5.2 and Mythos 5.2 read blocks from 5.1 and 5, and Fable 5.1 and Mythos 5.1 read blocks from 5. A downgrade drops the reasoning, whether it goes from 5.2 to 5.1 or from 5.2 or 5.1 to 5. For example, Mythos 5 to Fable 5.2 keeps the thinking, while Mythos 5.2 to Fable 5.1 doesn't. Dropped blocks aren't billed and cause no error.